**Testing a suspiciously short lemma**

A step that is disposed of in one line may rest on a general statement that does not hold. One way to test it is to write out the lemma in its general form and hunt for a 2×2 counterexample. Should the general version fail, the remaining task is to identify the special structure that rescues the specific case in the proof. In Anthropic's math-olympiad skill for competition problems, this attack on the "one-line lemma" is verifier pattern #40.